**I came across `anthropic_beta_memory` while browsing Anthropic's Terraform provider. What does it actually read?**

It reads a memory. In the Anthropic Terraform provider, a memory is a text document that sits at a path inside a memory store, for example at `/projects/foo/notes.md`. The `anthropic_beta_memory` data source makes that document and its details available to your Terraform configuration.

The provider manages an Anthropic organization and Claude Managed Agents resources as code. Its only official source address is `anthropics/anthropic`, and `terraform init` installs it from the Terraform Registry for any configuration that uses that address. The provider is in public beta, and Anthropic notes that there may be breaking changes that require updates to your configuration as development continues.